**Building a research bot on Managed Agents. Where does a link need to show up before the fetch tool will accept it?**

The `web_fetch` tool in Claude Managed Agents (beta) refuses any URL that is new to the session. Five places make a URL eligible:

- The text of a user message, which includes end-user text your application relays.
- The description of a `user.define_outcome` event.
- The address of a result from web search.
- The text of a page that `web_fetch` already returned, provided the full URL is shown and the page is not a PDF.
- The text of a custom tool's result when Claude called that tool directly, unless the result carries `is_error: true`.

A link found inside a fetched PDF report, for example, does not qualify through the fetched-page route.